**Telling the agent what kinds of tools it can search for**

When tool search is active in the Claude Agent SDK, tool definitions stay out of the context window until the agent searches for them. You can improve discovery by adding a system prompt section that names the categories of tools on offer, such as Slack, GitHub, and Jira. Python code passes that text through `system_prompt`, and TypeScript code uses the `systemPrompt` option of `query()`. A Python version:

```python
options = ClaudeAgentOptions(
    system_prompt={
        "type": "preset",
        "preset": "claude_code",
        "append": "You can search for tools to interact with Slack, GitHub, and Jira.",
    }
)
```